**What results did Asana report from adding Claude?**

Anthropic's customer story on Asana reported three results from Asana's Claude-integrated AI features. They increased goal clarity, they increased productivity, and they helped reduce decision-making time for executives. The story states these outcomes qualitatively and gives no percentages for them. It also describes how the benefit arises: with Claude handling routine tasks and surfacing critical insights, users can focus on strategic work that drives their organizations forward, delegating tedious parts of their workflow to AI.